Every Agent Skill has to state what it is called and also what it does and when Claude should use it. Those two pieces of information go in the YAML frontmatter, the metadata block of the Skill's `SKILL.md` file:

```yaml
---
name: analyzing-spreadsheets
description: Processes Excel files and generates reports. Use when working with spreadsheet data.
---
```

The first is carried by the `name` field and the second by the `description` field, which are the two fields the frontmatter requires.